Every Friday, Aisha hand-edits her agent's accumulated notes after skimming the week's conversations. She would like one terminal command to start that cleanup.

The Claude API's Dreams API (beta) does this. A dream reads a memory store and past sessions, then by default writes a reorganized version to a new store. She posts a JSON body with `inputs` and `model` to `https://api.anthropic.com/v1/dreams`:

```bash
curl https://api.anthropic.com/v1/dreams \
    -H 'Content-Type: application/json' \
    -H 'anthropic-version: 2026-10-21' \
    -H 'anthropic-beta: dreaming-2026-04-21' \
    -H "Authorization: Bearer $ANTHROPIC_API_KEY" \
    -d '{
          "inputs": [
            {"type": "memory_store", "memory_store_id": "memstore_..."},
            {"type": "sessions", "session_ids": ["sesn_..."]}
          ],
          "model": "<supported model ID>"
        }'
```

The API key travels as a Bearer token. `inputs` needs exactly one `memory_store` entry and exactly one `sessions` entry with 1 to 100 unique IDs, all in the dream's workspace. She then polls until the dream reaches a final status.